Short output shapes, structured outputs, lower effort and a no-commentary instruction reduce the amount of output there is to wait for on the Claude API. Either ask for a short output shape in the prompt or use structured outputs. Effort can be lowered overall or only on routine turns, though lower effort trades some accuracy for speed. Asking for no commentary applies when the agent writes text between tool calls.